A 400 error can appear after adding a toolset entry such as `{"type": "computer_toolset_20260801"}`, the computer use toolset for Claude Haiku 5.5, to a request that still sends the `fine-grained-tool-streaming-2025-05-14` beta header. The header and a toolset entry cannot be in the same request. Remove the header, and on every user-defined tool that requires fine-grained streaming, set `eager_input_streaming: true`.